# What should a candidate be compared with?

Every keep-or-revert decision in eval hill-climbing, the round-by-round improvement of a Claude-powered app against a fixed eval, is a comparison. The reference point depends on what has happened since the baseline, the score of the unmodified app.

The first question is whether the environment is still the one that was measured. The baseline carries a fingerprint of items such as the lockfile hash and disabled tools, and it is re-verified before each round's run. A mismatch leaves nothing valid to compare, and the remedy is a new baseline.

The second question is how far apart the measurements are. A drift of a few points between measurement days is common for identical code. Suppose the baseline scored 70 on Monday and a candidate scores 73 on Friday. If unchanged code also scores 73 on Friday, the change has shown nothing. For this reason, whenever time or an environment change separates baseline and round, a no-change control is scored alongside the candidate and becomes the gate. Where a stochastic build lies between the thing being changed and the score, the control repeats the build too, not merely the scorer.

The third question is how large a difference counts. The control re-run supplies a free estimate of the same-environment flip rate, the rate at which cases change outcome with no code change. A keep threshold should not be placed within that noise floor.

More repetitions or cases lower the floor, but the loop cannot grant them to itself when they alter the eval set or the budget. Either change goes back to the user first, in any round.